A release engineer, Keisha Agarwal, wants later steps in her workflow to know how many security problems were found and where the full details were written. The claude-code-security-review GitHub Action exposes two outputs, values that an action hands back to the workflow after it runs.

The first, `findings-count`, is the total number of security findings from the review. The second, `results-file`, is the path to a JSON file that contains the results. A step that only needs to know whether anything turned up can use the count, while a step that needs to process each finding can open the file at the path given by `results-file`. These two are the only outputs the README lists, so Keisha builds her reporting step around them.